Jonas teaches an evening programming course and is writing setup instructions for a class on building Claude agents. He needs to know what students must install to get the project creation command and the checking agents.

According to the README of the Agent SDK Development Plugin, the plugin is included in the Claude Code repository, and the procedure has two points. The first is to ensure that Claude Code is installed. The second is that the plugin's commands and agents are then automatically available. Those are the `/new-sdk-app` command, which creates a Claude Agent SDK application, and the verifier agents `agent-sdk-verifier-py` and `agent-sdk-verifier-ts`, which check Python and TypeScript applications. Going by the README, Jonas's handout needs Claude Code as the prerequisite, after which students can start a project with `/new-sdk-app`.